# Shift handover: thinking-block 400s, day two

**State.** Conversations on `claude-mythos-5-1`, a Claude model with preserved thinking, were failing the Claude API's prefix check, which rejects a thinking block when content before it has changed. The 400 error says the block "is bound to a different conversation". The cause was our code reordering `tools` mid-conversation.

**Already tried, so please don't repeat:**

- *Automatic retries.* These can't work, because the history sent again still holds our change.
- *Deleting the block named in the message.* Removing that single block isn't enough.

**What is deployed.** Affected conversations send this, so the API drops invalid thinking and the request goes through. It can cost more and affect output quality and latency.

```json
{
  "thinking": {
    "type": "adaptive",
    "block_binding": {"prefix_mismatch_behavior": "drop_block"}
  }
}
```

**Two snags we hit.** One worker kept getting an error that asked for the header. That symptom means `anthropic-beta: thinking-binding-controls-2026-08-01` isn't reaching the API. The setting depends on that beta, so SDK code has to use the beta Messages method and pass the beta name.

A second worker sent the setting on one request only and failed on the next. The API holds nothing over between requests, so every later request in the conversation needs it. We now save it next to the conversation, which also covers chats resumed after the code fix, since their saved history keeps the change.

**For your shift.** Make sure each running conversation continues to receive the `system` and `tools` of its last successful request. If a conversation had a secret, personal data or injected text removed, or its requests turn thinking off, remove the thinking by hand instead of using `"drop_block"`.